The "Cite check" notice closes the aia-generation skill's default AI impact assessment template (ai-governance-legal plugin, anthropics/claude-for-legal). It warns that the regulatory citations were generated by an AI model and have not been verified against primary sources. Before the assessment is certified or relied on, each cited provision must be checked in a legal research tool (Westlaw, EUR-Lex or the firm's platform) for pinpoint, currency and any delegated or implementing acts. Source tags such as `[EUR-Lex]` or `[web search — verify]` show where a citation came from, and `verify` tags carry higher fabrication risk and should be checked first.